**Am I right that The L Suite's Lloyd plugin draws on what its own community of lawyers knows, with citations?**

Yes. In its Claude marketplace listing, The L Suite says that Lloyd connects users with "the collective knowledge of 5,000+ inhouse counsel in The L Suite community," and it describes that knowledge as "cited & sourced." The figure of more than 5,000 in-house counsel is The L Suite's own count, as is the description of the material. One condition applies: access to Lloyd is members only, which means that it is limited to members of The L Suite.